A tool can cause errors and retries even when the agent ends up with the right answer, so the ✅ alone hides friction. Call counts, duration and the agent's own written account reveal it. One case: 6 calculator calls over 19.65 seconds, a rejected `^` operator, unavailable rounding functions, and still a correct result of `1013.37`. Those figures came from the $200,000 mortgage task in the sample report of the Claude Cookbook's "Tool evaluation" recipe (September 2025, agent loop set to `claude-sonnet-4-6`), where the trouble surfaced in the agent's Summary and Feedback.